**Where the narration between tool calls went**

Rendering only `text` blocks was enough to show Claude Opus 5's commentary during an agent run. Claude Fable 5.2 puts that commentary in progress-update `thinking` blocks, so the interface has to draw the ones that aren't empty. It also has to ask for their content. Choose `"summarized"` to get progress updates together with reasoning, or the beta value `"updates"` to get the updates alone. The Messages API field that takes either value is `thinking.display`.